**Checklist: four MCP strings that need different handling**

Several values in the Model Context Protocol (MCP) schema version 2026-07-28 are typed simply as `string`, yet each has its own meaning. This checklist is for developers who consume them.

**`lastModified`: parse it as a date.** The field belongs to `Annotations`, the set of optional hints (`audience`, `priority` and `lastModified`) that a client can use when deciding how to use or display an object. It records when the resource was last modified and should be in ISO 8601 format, as in `"2025-01-12T15:00:58Z"`. It might reflect the last activity in an open file or the time the resource was attached. Allow for its absence.

**`Cursor`: do not parse it.** This type is a string token that represents a cursor for pagination. It is opaque, so its contents are not something to interpret.

**`src`: check where it points.** In `Icon`, the type for an image shown in a user interface, `src` is a standard URI in one of two forms: an HTTP/HTTPS URL, or a `data:` URI holding Base64-encoded image data. A consumer SHOULD take steps to ensure that a URL serving an icon is on the client's or server's own domain or a trusted one. It SHOULD also take precautions with SVG images, which can contain executable JavaScript.

**`mimeType`: treat it as an override.** This optional `Icon` field supplies the MIME type when the one that comes with the image is missing or generic. Example values are `"image/png"`, `"image/jpeg"` and `"image/svg+xml"`.